# Briefing: where figures need checking in month-end-prep

Anthropic's small-business plugin includes month-end-prep, a skill that reconciles a business's ledger at the end of a month. This briefing covers four places where the skill says a number is unreliable, unfinished or unavailable.

**QuickBooks totals.** The skill's warning is blunt: "QuickBooks summary fields lie." It names two faults. The accounts payable (AP) aging summary nets vendor credits into its buckets, so the overdue figure can come out negative. The profit and loss (P&L) summary can show expenses of zero even though real expense rows exist. Before quoting a total from any QuickBooks summary object, Claude is told to read `shared/quickbooks-report-traps.md`, and to add up the rows or use the detail call.

**Xero bank lines.** An attention signal is a ledger's own marker for unfinished items, and in Xero it is bank lines that remain unreconciled. Xero counts as a ledger of record, with a register shaped from bills, invoices and the bank queue. `reference/xero-reconcile.md` maps it.

**Zoho Books exports.** This ledger of record offers invoices, expenses and purchase orders as its document register, along with bank balances. The uncategorised count is what signals work to be done. No endpoints exist for reports or the bank feed, so exports have to provide both the P&L and the payout match, as mapped in `reference/zoho-books-reconcile.md`.

**Card and expense spending.** Money spent and money coded in the ledger may not agree. The skill uses card and expense detail from Ramp and Expensify to close that gap.